Jonas, a solo game developer, has two automation wishes for Claude Code. First, a server he already connected over MCP has a tool he would like called automatically at a certain point in the session. Second, he has a check that is a judgment call, one he can state in a sentence but can't express as a script.

Two hook handler types match these needs. A hook handler is what Claude Code runs when an event fires and its matcher matches, and the `type` field selects the kind.

For the first wish, an MCP tool hook (`type: "mcp_tool"`) calls a tool on a configured MCP server. For the second, a prompt hook (`type: "prompt"`) sends a prompt to a Claude model for single-turn evaluation, and the model returns its decision as JSON. If the check had to read or search files first, the experimental `"agent"` type is the one that spawns a subagent with tools.